Security posture attestation activities in the Compliance API Activity Feed identify the person behind them. Each activity that a person caused records four values: the user ID, the email address the person had at the time, the request's IP address, and the request's user agent. Any key that covers the organization and holds `read:compliance_activities` or `read:org_audit` can read them. That access continues after the person leaves the organization or their account is deleted.